`pollFrequency` is an optional field in `tasks/get` responses under Model Context Protocol (MCP) proposal SEP-1686 (Tasks, created 2025-10-20). Its value is in milliseconds and suggests a polling interval. Receivers, the parties executing a task, MAY include it, and requestors, the parties checking the task's status, SHOULD respect it when provided.

```json
"result": {
  "taskId": "786512e2-9e0d-44bd-8f29-789f320fe840",
  "keepAlive": 30000,
  "pollFrequency": 5000,
  "status": "submitted"
}
```

SEP-1686 is preserved as a historical record of the experimental tasks feature in the `2025-11-25` specification.